A chief revenue officer names six big deals and asks whether reps reached those buyers through Common Room first. She then adds a broader question: how much of everything won did Common Room bring in? The roi-attribution skill in the Common Room plugin handles these on separate paths with separate limits.

The six deals fit Path B, which checks whether Common Room was first on up to 10 named opportunities. Path B works at the contact level, covers workflow actions only, and needs action logs to be enabled. The broad question goes to Path C. For "How much of all our pipeline/won did Common Room source", the skill provides only the outcomes plus an activity trend, and it labels that result as correlation.